`span.outcome_evaluation_end` and `session.status_idle` are server-sent events (SSE) types in Claude Managed Agents, belonging to the event stream. Webhooks have a separate namespace with similar-looking names: their `data.type` values include `session.outcome_evaluation_ended` and `session.status_idled`. Do not reuse SSE constants in a webhook handler. This Python branch, with `event` returned by `client.beta.webhooks.unwrap()`, uses the correct webhook name:

```python
data = event.data
match data.type:
    case "session.status_idled":
        session = client.beta.sessions.retrieve(data.session_id)
```